**Rust SDK: my builder sets model, max tokens and messages. Where does the JSON schema go?**

For typed output, it stays out of the builder. In the Claude Rust SDK you name the output type as the type parameter of `parse()`. The SDK takes that type's schema, transforms it, and sends it as `output_config.format`, the request field for JSON outputs.

```rust
#[derive(Debug, Deserialize, JsonSchema)]
struct ContactInfo {
    name: String,
    email: String,
}

let params = MessageCreateParams::builder()
    .model(Model::ClaudeOpus5_6)
    .max_tokens(1024)
    .messages([MessageParam::user(prompt)])
    .build();
let response = client.messages().parse::<ContactInfo>(params).await?;
```

Here `prompt` is your message text and `::<ContactInfo>` supplies the schema. The type must derive `Deserialize` and `JsonSchema`, and the deserialized value comes back in `parsed_output`.